Documenting a feature right after implementing it in Claude Code is a case where staying in the same session can pay off, since a fresh session would make Claude reread the files at a cost in time and money. For new work, the concern is context rot, the decline in performance as context grows. It may occur even though 1M context lets longer jobs like building a full-stack app from scratch be done more reliably. Anthropic's general rule of thumb, from its guide of April 15, 2026, is that a new task should come with a new session.